Primary Owner Data Exports are a Claude for Education capability that lets the Primary Owner, the university's designated account manager, request access to a user's data. An export may contain the user's conversations with Claude, the files they uploaded and their usage patterns. The capability is disabled by default, and the Primary Owner needs to contact Anthropic support to request and enable it.